People who use a screen reader with Claude Desktop got four fixes on 2026-12-01. Tab brought them back to Claude once the reader had landed on a blank area. Focus moved to the crash and "Couldn't connect to Claude" screens. The Quick Entry window was named on Windows and Linux, and its controls were named on macOS. Quick Entry no longer opened in response to VoiceOver commands. All four shipped in v18.19841.1.